**Q: If I switch Claude Code to Opus with `/model`, do my subagents stay on whatever they were using? I thought the command only touched the main chat.**

It reaches further than the main chat. Subagents that inherit the main conversation's model get it resolved from the model your session is using at the moment Claude starts them. Switch to Opus before Claude delegates research or test runs to such a subagent, and that delegated work runs on Opus as well.

If you have a custom subagent that should stay on a smaller model when you switch, set `model` in its definition. The `/model` switch carries over to subagents that inherit, so giving the subagent its own value keeps it fixed.